**Q: Which tools in the Draup for Sales connector deal with a single company? I'd like the exact names.**

The account-level tools in the Draup for Sales listing in the Claude marketplace carry the prefix `accounts_`. They include:

- `accounts_customers_summary_v3`
- `accounts_financials_forecast_v3`
- `accounts_financials_revenue_by_region_post_v3`
- `accounts_financials_revenue_rnd_timelines_v3`
- `accounts_get_skills_architecture_v3`
- `accounts_hiring_timeline_v3`
- `accounts_talent_flow_workforce_trends_v3`

The listing names four more with the same prefix: `accounts_financials_get_financials_tabs_v3`, `accounts_hiring_demand_category_v3`, `accounts_talent_flow_insights_locations_v3` and `accounts_talent_flow_top_metrics_v3`. Every one of these names ends in `_v3`. Draup describes the connector as read only, so it retrieves Draup data and never changes anything in the user's Draup account.